The runbook search service at an electric utility accepts requests only for hostnames on its own list. Once it's connected to Claude, every call ends with status 421.

The service is a Model Context Protocol (MCP) server behind an MCP tunnel in Claude Enterprise. The tunnel's proxy logs `request completed` with 421, and since the proxy hands back the server's response unchanged, the refusal comes from the server. What it refuses is the `Host` header. That header holds the host and port of the route's internal URL, the address that the proxy forwards to.

The developer looks up the route's internal URL and adds its host and port together to the server's allowed hosts, in a form like `docs-mcp.example.corp:8080`. If the tunnel is a research preview one, the fix applies on release 3.0.0 or later only.